**User-defined MCP servers in Claude Desktop on 3P Code sessions**

An MCP (Model Context Protocol) server reaches a Code session in Claude Desktop on 3P from one of several origins. The organization can manage it, a plugin can bundle it, or the user can define it on Claude Code's side. Users have three ways to define one: an entry in `~/.claude.json`, an entry in a project's `.mcp.json`, or the `claude mcp add` command. Defining a server doesn't guarantee that it loads. Claude Desktop translates several of the organization's configuration keys into Claude Code managed settings, and that policy decides what the session accepts. The policy outranks user and project settings, although a separately deployed Claude Code policy can replace it.

Three keys keep user-defined servers out of a Code session.

The first is `managedMcpServers`, once it has at least one entry that isn't `policy-only`. The managed servers still load, since the app connects them and supplies them to the session itself. Servers bundled in plugins load as well.

The second is `strictPluginOnlyCustomization` set to `["mcp"]`. It blocks user-defined servers even when `managedMcpServers` lists no server, so an organization with nothing to distribute can still apply the restriction. Every device should run Claude Desktop 19.56994.0 or later before an administrator sets it, because on an earlier version the key can turn off other settings.

The third is `allowedPluginMcpServers`, which also reaches plugins. With it set, a server bundled in a marketplace plugin, or in a plugin that the user installed, connects only when its URL matches an entry in the list.